Mode 4 of the renewal-tracker skill in Anthropic's commercial-legal plugin (claude-for-legal repository) is labelled "the bad news report". It lists agreements whose cancel-by deadlines have passed with no cancellation recorded, then offers three options. One is to negotiate a late cancellation, which the skill says rarely works but is worth asking. Another is to accept the renewal and mark next year's cancel-by date now. The third is to check the agreement for other termination rights, such as termination for convenience or for cause.